The "do not merge" recommendation appears in a `/claude-api hillclimb` final report when the test-score delta (baseline versus winning version of the Claude-powered app, measured on held-out eval cases) is within noise of zero. Either of two conditions puts it there: the confidence intervals of baseline and winner overlap, or a paired test over cases isn't significant. The report states that outcome plainly and does not present a marginal gain as a win.